**Worked example: from AWS onboarding to recovery with the Eon plugin for Claude**

This hypothetical example follows an operations engineer who has added the Eon plugin from the Claude marketplace. The plugin includes an Eon connector, which connects to mcp.eon.io, along with skills for specific tasks on the Eon platform. The engineer uses three of those skills.

**Stage 1: connecting an AWS account.** The engineer needs to bring an AWS source account onto the Eon platform, which is the job of `aws-onboarding`. With its guidance, she views the existing connections, deploys the Eon CloudFormation stack that provisions the IAM role, and registers that role.

**Stage 2: creating a backup policy.** Next she turns to `backup-policy-creation`, which leads users through four parts of making a policy in Eon:

1. Choosing the policy type.
2. Defining the resource selector.
3. Configuring schedules with vaults and retention.
4. Submitting the create request.

**Stage 3: responding to a finding.** Suppose that a malware finding later appears on one of the team's Eon-protected resources. The `ransomware-remediation` skill applies here, since it investigates three kinds of findings on resources that Eon protects: ransomware, malware, and data anomalies. It also builds a remediation playbook for the affected resources. The restore target in that playbook is each resource's last verified-clean recovery point.